**Four kinds of code that alter a message's thinking blocks**

A retry path that strips reasoning and records nothing, a self-written stream parser that misses the `signature_delta`, a serializer that throws away unfamiliar block types or empty `thinking` blocks, and a filter on `type == "thinking"` all change which blocks a Claude API message carries on replay. That undermines preserved thinking, the reuse of earlier reasoning. When `prefix_diff.py` compares the two requests, the shared symptom is `! messages[i] re-sent with a different set of thinking blocks`.